**How far a session's BigQuery job can reach**

Anything the Google Cloud service account may read, table or bucket, is readable by a BigQuery job that a Claude Code session runs with that account's key through the self-hosted Agent Proxy (public beta). Writes extend to every dataset or bucket where the account has write access, even one owned by a different organization. The targets of jobs and queries are listed in the request body, which path limits leave unchecked. A prefix like `/bigquery/v2/projects/<project>/` therefore constrains nothing more than the project that appears in the URL.